**Questions and answers about Common Room's contact-research skill**

**What is it, and what sets it off?**
It is a skill in the partner-built Common Room plugin, found in Anthropic's knowledge-work-plugins GitHub repository. It researches one specific person with Common Room data, whether or not that person is in the user's workspace yet. Any contact-level question triggers it, including "who is [name]", "look up [email]", "research [contact]", "is [name] a warm lead" and "what does [email] do".

**Can a rep look someone up from a GitHub handle?**
Not directly. According to the skill, no Contact filter takes a handle, whether from LinkedIn, Twitter/X or GitHub. Claude is told to ask for an email, or for a name and company.

**Will the skill assign a persona based on a job title?**
No, it forbids guessing from title alone. Personas normally come from Spark, Common Room's research on a contact, in the `sparkSummary` property. If that property is null, Claude may infer a persona from real activity such as recent actions or website visits, and must say the persona is inferred. With neither Spark nor activity, the persona is Unknown.

**Does the skill always suggest outreach when a champion changes jobs?**
It does not. If the champion's new company is a customer or has an open opportunity, the instruction is to tell that company's owner instead of offering outreach. Otherwise, provided the move is worth acting on, Claude offers either outreach through the compose-outreach skill or enrollment through the contact-actions skill.